**Why a retried request might miss the cache**

Imagine an application with a long cached system prompt that receives a 429 from the Claude API and resends the request at standard speed. The retry may be slower than expected for a second reason: if the two speeds keep separate cached prefixes, the prompt cache is cold for that retry. This is a scenario to plan for when adopting fast mode, set with the `speed` field. The Fast Mode documentation is where to confirm its rate limiting and whether cached prefixes are shared across speeds.